Last spring, the office manager of an architecture practice blocked a connector from the directory. The partners have since reconsidered, and they want staff to be able to ask for it again.

Delete Connector Request Block in Anthropic's beta organization API undoes the earlier decision. A Connector Request Block is the organization's block on one directory connector, and this endpoint removes that block for the connector given in the path:

```
DELETE /v1/organizations/connector_request_blocks/{directory_connector_id}
```

The office manager supplies the connector's `directory_connector_id`. Once the block is gone, members can ask for the connector again, which is the stated purpose of the endpoint. Only that one directory connector's block is removed. The same path with `POST` is how a block is set, and with `GET` how it is retrieved.